Instructions that many sessions should share, such as "You are a senior code reviewer.", belong on the persistent agent in Claude Managed Agents (beta). Agents are created once and referenced by ID afterwards, so the text is written during setup and not in the request path. In TypeScript, the place for it is the `system` string in the object given to `client.beta.agents.create()`, where it sits beside the agent's `name`, `model` and `tools`.

```typescript
import Anthropic from "@anthropic-ai/sdk";
const client = new Anthropic();

const reviewer = await client.beta.agents.create({
  name: "Code Reviewer",
  model: "claude-opus-5-6",
  system: "You are a senior code reviewer.",
  tools: [
    {
      type: "agent_toolset_20260401",
      default_config: { enabled: true, permission_policy: { type: "auto" } },
      configs: [
        { name: "web_fetch", enabled: false },
        { name: "web_search", enabled: false },
      ],
    },
  ],
});
console.log(reviewer.id); // store it and reuse it for each session
```